# Troubleshooting: An MCP Registry Aggregator Lists Server Versions in the Wrong Order

**Applies to:** MCP Registry aggregators that order the `server.json` version strings of published MCP servers. The MCP Registry is in preview, so breaking changes or data resets may occur before general availability.

**Symptom: a prerelease appears as newer than its regular release.** A publisher released `1.2.3` and afterwards `1.2.3-1`, and the aggregator ranks `1.2.3-1` higher.

Check whether the aggregator sorts everything by publication time. Aggregators SHOULD try to read each version as a semantic version wherever that is possible; this is a recommendation, not a MUST-level requirement. If both strings turn out to be valid, semantic versioning's own comparison rules should decide, and those rules place `1.2.3-1` before `1.2.3`.

**Symptom: date-style versions have no sensible order.** A server uses strings such as `2025-06-18` or `2025.06.18`, which the registry allows but classifies as non-semantic dates.

Check whether the aggregator has a fallback for strings that fail semantic parsing. When neither of two versions is a valid semantic version, the recommended basis for ordering is the published timestamp of each. Note that `2025.6.18` is a semantic date while `2025.06.18` is not, so similar-looking strings can fall under different rules.

**Full check.** Compare the implementation with the four recommended rules in their listed order. First comes the "latest" mark, which the MCP Registry assigns at publication: a version carrying it is treated as later. Second, a pair of valid semantic versions uses semantic versioning comparison. Third, a pair of non-semantic versions uses published timestamps. Fourth, in a pair with one of each kind, the semantic version is treated as later.